A support team lead keeps copying answers from her private chat with Claude and pasting them into the team's Slack channel, because Claude isn't a member there.

The Claude app for Claude Tag gives a workspace member four ways to add Claude to a channel:

- Run `/invite @Claude` in the channel.
- Select **Add to channel** on a channel that Claude suggests in a direct message.
- Select **Approve and post** on a message Claude drafts in a direct message for a public channel it isn't a member of. Claude then posts the message and joins that channel.
- Select a channel in the weekly suggestion message, which goes to the person who connected the workspace.

For her, the invite command is the most direct. If the team channel is public, approving a drafted message also replaces the pasting, and Claude joins in the same step.